**Q: I only want Claude to rework one spot in my design, not the whole thing. How do I point at it?**

Use a comment. In a Claude artifact such as a design or deck, click **Comment**, click the spot you want changed, write your request, and keep **Send to Claude** checked so that the request goes to Claude.

Docs work a little differently. In a Claude Doc, select the text you want changed, add a comment, and mention **@Claude** in it.

This approach suits a change to one part of the artifact. A tiny fix like a single word you can type yourself, and a change to the whole artifact is something you ask for in the conversation.